To get a certificate authority (CA) that serves a single Claude Enterprise MCP tunnel, when replacing your own supplied CA and key, begin in a freshly made empty directory. The configuration sets `CN=MCP Tunnel CA` and three extensions: `basicConstraints=critical,CA:TRUE,pathlen:0`, `keyUsage=critical,keyCertSign,cRLSign` and `subjectKeyIdentifier=hash`. A 1825-day certificate lands in `ca.crt` and its `secp384r1` key in `ca.key`, both produced under `umask 077` by `openssl req`:

```bash
(umask 077; openssl req -x509 -newkey ec -pkeyopt ec_paramgen_curve:secp384r1 \
  -pkeyopt ec_param_enc:named_curve -nodes -sha384 -days 1825 -keyout ca.key -out ca.crt \
  -config <(printf '%s\n' '[req]' prompt=no distinguished_name=dn x509_extensions=ca \
    '[dn]' 'CN=MCP Tunnel CA' '[ca]' basicConstraints=critical,CA:TRUE,pathlen:0 \
    keyUsage=critical,keyCertSign,cRLSign subjectKeyIdentifier=hash))
```